**`thinking-display-updates-2026-08-18`**

Sending this beta header unlocks `"updates"`, the third value of `thinking.display`, added on September 1, 2026. Under `"updates"`, reasoning arrives with an empty `thinking` field, just as it does under `"omitted"`. The difference lies in the short progress updates that Claude Fable 5.1, Claude Mythos 5.1, and Claude Fable 5 write between tool calls: those are returned as text. At most one `thinking` block appears before a tool call.